A wedding planner's vendor-sourcing agent used to have the Python client shrink long conversations locally, and it also copies each turn into a list of its own that it passes back in. After the move to version 1.x of the `anthropic` SDK, the local shrinking is gone.

That feature was client-side compaction, enabled with `client.beta.messages.tool_runner(compaction_control=...)`. Version 1.x removed it in favour of server-side compaction, a beta that the tool runner turns on with `betas=["compact-2026-01-12"]` and a `compact_20260112` edit in `context_management`.

The hand-kept list needs attention too. When the loop around the runner rebuilds `messages` itself, it must append the whole `message.content` of each message, compaction blocks included. Code that picks out only the blocks it cares about, such as text, drops the compaction blocks and has to be changed to keep the full content.